An update meant for customers should describe what they are now able to do, and it should not be an account of what the team built. It should also carry no ticket numbers, no technical implementation details and none of the company's internal jargon. These tips for customer updates appear in the stakeholder-update skill, which ships in the product-management plugin in Anthropic's anthropics/knowledge-work-plugins repository on GitHub.